Walt runs a small accounting practice. His recent numbers show what sold last quarter, yet he knows demand shifts with the calendar and doesn't want next month's promotions based only on the past.

The seasonality step of the content-strategy skill, part of Anthropic's Small Business plugin, addresses that in three ways. If Walt has shared seasonal patterns of his own, Claude weights its recommendations against them. For categories without strong user data, Claude turns to industry benchmarks; the skill's example is "Q1 is strong for tax services". Finally, Claude deals with timing by flagging products that should ramp up or down in the next 30 days based on seasonal patterns. This step comes after the sales analysis and before the 30-day brief is built, so the flags inform what Walt is told to promote.